`aws-external-anthropic.amazonaws.com` is the service principal that an AWS KMS key policy must grant access to before the key can serve as a customer-managed encryption key (CMEK) on Claude Platform on AWS. The key also has to be single-region and sit in the same AWS account and region as the workspace it is attached to. AWS KMS is the only supported provider: Google Cloud KMS and Azure Key Vault keys cannot be registered.